**Q: Got a prompt I can paste into Claude Cowork for a customer postmortem?**

Here is one, written for an incident numbered INC-4417. Swap in your own incident ID:

```
Draft the customer-facing incident review for INC-4417. Pull the war-room thread, tickets from the impact window, deploys from the prior 24 hours, and direct customer quotes. Reconstruct the timeline, quantify how many customers were impacted and for how long, and write the first cut in our template with recommended remediation owners.
```

The prompt names the audience, lists the material Claude should gather, and spells out the deliverables: a timeline, an impact figure, and a first draft in your template. "Our template" refers to the customer-postmortem template in the working folder that you gave Claude access to in the Claude desktop app.